When a Claude Agent SDK app fails at startup on macOS or Linux while running as root, check which permission mode it uses. The mode that skips permission prompts and grants Claude full system access, `bypassPermissions`, should be run from a non-root user account on both platforms to avoid that startup failure. The mode is set through `permission_mode` in Python or `permissionMode` in TypeScript.